A platform engineer at a logistics company has retired a nightly route-planning job, but the service account it ran under still belongs to the team's staging workspace. She wants that one membership gone.

The Claude API has a call for this in its beta organization API: Remove Workspace From Service Account. It removes a service account from a workspace, using a DELETE request whose path names both of them:

```
DELETE /v1/organizations/service_accounts/{service_account_id}/workspaces/{workspace_id}
```

She fills in the service account's ID and the staging workspace's ID, and authenticates with an OAuth access token that has the `org:admin` scope, because Admin API keys are not accepted here. A successful call returns 200 with `type` set to `"service_account_workspace_member_deleted"`. If the staging workspace were archived, the call would return 400.